An agent that a dynamic workflow script defines runs as a thread of the same session in self-hosted Claude Managed Agents, where dynamic workflows are in beta. It has the tools, the credentials and the permission policies of the session's agent. This differs from the script that defined it: the interpreter running the script keeps it away from credentials, yet the agents it starts have the ones that the session's agent has.